**`max_tokens` and `refusal` as stop reasons**

`max_tokens` and `refusal` are stop reasons on the Claude Messages API, and both end an async tool loop early. An async tool loop is application code that calls the API directly, runs slow tools in the background and sends their results later, on a model that supports async tools. The application should handle these stop reasons itself. They are two examples and not a complete list. When the stop reason is `max_tokens`, the fix is to raise the `max_tokens` value in the loop's request and run the program again.